**A 400 response to a file download**

An HTTP 400 from `GET /v1/files/{file_id}/content`, the Download File endpoint in the Claude API's beta Files API, can stand for several different specific errors. Client code tells them apart by reading `error.details.error_code` in the response body instead of relying on the status. One value that can be found there alongside status 400, and not 404, is `file_not_downloadable`.